`LastName` is a field that Salesforce requires on a Contact record. The `crm-autopilot` skill in Anthropic's small-business plugin tells Claude to take the value from the email signature or the calendar invite. If neither provides it and the last name is unknown, Claude is to ask the owner before creating the contact. Inventing a last name is ruled out.